# How to Send a First Zoom GraphQL Request in Python

These steps follow the GraphQL reference in the Zoom plugin, a partner-built plugin in Anthropic's knowledge-work-plugins repository.

1. **Join the beta.** The Zoom GraphQL API requires signup at https://beta.zoom.us/key/GRAPHQL. Not every Zoom REST endpoint is available through it yet.
2. **Obtain an access token.** Authentication is the same OAuth 2.0 that the Zoom REST API uses, and either Server-to-Server OAuth or user-authorized OAuth works. A token is valid for 1 hour.
3. **Note the two addresses.** Requests go to `https://api.zoom.us/graphql`. The playground is at https://nws.zoom.us/graphql/playground.
4. **Write a helper.** Each request is an HTTP POST whose JSON body holds `query` and `variables`. The helper below raises the first error message if the result contains `errors` and returns `data` otherwise.

```python
import requests

def graphql_query(query, variables=None):
    response = requests.post(
        'https://api.zoom.us/graphql',
        headers={
            'Authorization': f'Bearer {access_token}',
            'Content-Type': 'application/json'
        },
        json={
            'query': query,
            'variables': variables or {}
        }
    )

    result = response.json()

    if 'errors' in result:
        raise Exception(result['errors'][0]['message'])

    return result['data']
```

5. **Pass it a query.** The reference's example for listing users requests the first 100, names the fields wanted for each one, and asks for `pageInfo` with `hasNextPage` and `endCursor`.

```graphql
query ListUsers {
  users(first: 100) {
    edges {
      node {
        id
        firstName
        lastName
        email
        department
        type
        status
      }
    }
    pageInfo {
      hasNextPage
      endCursor
    }
  }
}
```